**If an answer gets half the points right, the Claude Cookbook RAG eval gives it partial credit, doesn't it?**

It does not. In the recorded end-to-end evaluation of the Claude Cookbook's retrieval augmented generation (RAG) guide, published July 2, 2024, the verdict of the judge model, Claude 3.5 Sonnet, was binary: `<is_correct>` was either `true` or `false`.

A question about two advantages of Claude for Sheets shows the effect. The generated answer matched the reference Correct Answer on parallel evaluation and testing. For the second advantage it described an integrated workflow and centralized environment, whereas the reference named office tasks like survey analysis and online data processing. Claude 3.5 Sonnet's explanation called the answer "partially correct", but one of the two key points was missing, so the verdict was:

```xml
<is_correct>false</is_correct>
```